**Planning a multi-panel monitor for a multiagent Claude Managed Agents session**

Suppose a session has a primary thread and two subagents, each on its own child thread, and a monitor should show all three writing in real time. With default settings each panel would stay empty until a model request finished, since assistant text arrives only as buffered `agent.message` events. Live previews remove that wait by delivering the text incrementally during generation.

**How many connections?** Three. Previews are thread-scoped, so a connection previews only the thread that it reads. The session-level stream is limited to the primary thread, and nothing previewed on a child thread is cross-posted to it.

| Panel | Stream |
| --- | --- |
| Primary thread | `GET /v1/sessions/{id}/events/stream` |
| Each subagent | `GET /v1/sessions/{sid}/threads/{tid}/stream` |

Both endpoints take the `event_deltas[]` query parameter, and each connection sends it separately. The thread endpoints require the managed-agents beta header. When a URL is tested in a shell, it has to be quoted or have its brackets written as `%5B%5D`, because bare `[]` is a glob pattern there.

**Opening the primary panel.** The Python SDK's beta client takes the parameter as a list:

```python
stream = client.beta.sessions.events.stream(
    session_id=session.id,
    event_deltas=["agent.message"],
)
```

**How many accumulators?** Also three. An accumulator collects preview text and replaces it with the buffered message when that arrives, and each connection gets its own instance. A monitor built on the Python, TypeScript or Go SDK can use the accumulator helper shipped with it. With another SDK, the team implements the accumulate-and-reconcile pattern manually on the generated event types.